A marketplace can show up under `extraKnownMarketplaces` in your Claude Code user settings even though you never edited that file by hand. Claude Code puts it there itself when you add a plugin marketplace from the command line, and it saves the marketplace to disk in the same operation. The command responsible for both writes is:

```bash
claude plugin marketplace add
```

The settings entry it creates lands in user settings specifically.